**Definitions and payloads in `merchant_agent`: a comparison**

The `merchant_agent` package in Anthropic's anthropics/commerce-agents repository holds what the merchant agent's three runtime paths share. Several of its modules have similar territory and are easiest to tell apart in pairs.

**Cached prompt versus per-request prompt.** Both halves come from `prompt.py`. The output of `build_static_system` is cached. The output of `build_dynamic_context` is fenced and is built per request.

**Tool contracts versus presentation schemas.** `tools/registry.py` lists the tool contracts in a fixed order, with `run_analysis` joining the list when `enable_analysis` is set. `tools/presentation.py` is narrower, containing payload schemas for the three built-in presentation tools. Chips are found in neither file, since they live in `commerce_common`.

**Serialization versus enrichment.** Tool-result payloads are the work of `serialization.py`: the search header, the listing record with variant rows, pricing context and alerts. By contrast, `enrichment.py` connects items to existing data. It resolves metric picks to session values, joins digest items to records and builds the preview from the staged record. Partial payloads during streaming are also handled there.

**Grounding versus fencing and memory.** `grounding.py` contains the metrics and queue grounding rules and the `change_requested` detector, for the earlier models. The `merchant_data` fence and the extraction prompt are held by `fencing.py` and `memory.py`.